An operations lead at a consultancy has been asked to write a one-line inventory of every add-on the team uses with Claude, including what each one lets Claude call. One entry on his list is the Oxford Economics MCP connector, the Claude marketplace plugin that brings in Oxford Economics' research and forecasts. His line is short, because the connector includes two tools, whose exact names are EconomicAnalysis and EconomicData. They divide the work by type of output. EconomicAnalysis supplies narrative answers based on Oxford Economics reports and research, while EconomicData supplies numerical data and forecasts. He also adds a caveat from the marketplace listing: Anthropic does not control which tools developers make available and cannot verify that they won't change, so the inventory reflects the tools as listed.